A first-year high school biology teacher knows his strongest students need something more, but he runs out of ideas after "do a bonus question." He would like a short menu of directions that count as real challenge.

Rule R7 in the science reference of the `k12-lesson-differentiation` skill, part of Anthropic's anthropics/k12-teacher-skills repository, supplies one. A real above-level extension requires at least one of six things:

- engineering application
- a counter-phenomenon or anomalous case
- quantification (grades 3+)
- a forward PE preview, where PE means Performance Expectation
- scientific argumentation
- a societal/ethical dimension (grades 6–12)

One is enough. Two options carry grade limits: quantification starts at grade 3, and the societal/ethical dimension applies to grades 6–12, so his high school class can use all six. The list serves R7's test that an extension must demand new thinking beyond what at-level students already do.